**Q: For a Q1 2025 ledger export in TRES Finance, the end of the range should be the last second of March 31 in ISO format, correct?**

Correct. According to the `tres-report-create` skill in the TRES Finance plugin for Claude Code, LEDGER and AUDIT_LOG reports take their date range through `timestamp_Gte` (the start) and `timestamp_Lte` (the end), both in ISO 8601. "Q1 2025" becomes these variable values:

```json
{
  "timestamp_Gte": "2025-01-01T00:00:00Z",
  "timestamp_Lte": "2025-03-31T23:59:59Z"
}
```

The whole of "2025" keeps the same start and uses `2025-12-31T23:59:59Z` as `timestamp_Lte`. LEDGER and AUDIT_LOG are values of `entitiesType`, the category that each TRES report belongs to.